The Mixpanel connector in the Claude marketplace includes seven tools for queries, reports, dashboards and replays. They are Get-Query-Schema, Run-Query, Get-Report, List-Dashboards, Get-Dashboard, Create-Dashboard and Get-User-Replays-Data. These are the last seven entries in the list of 20 tools that the connector provides for working with Mixpanel data in Claude.